Setting `max_tokens` inside the advisor tool definition has two effects in the Claude Messages API (beta header `advisor-tool-2026-03-01`). It caps the advisor model's output on each consultation by the executor model, counting thinking and text together, with 1024 as the lowest allowed value. It also adds a `stop_reason` field to both result variants, `advisor_result` and `advisor_redacted_result`. Leave `max_tokens` out and that field is omitted.

```json
{"type": "advisor_20260301", "name": "advisor", "model": "claude-opus-5-6", "max_tokens": 2048}
```